Devraj joined a protein engineering team three weeks ago. His manager asked what earlier groups learned about a stability problem, and the answer is scattered across dozens of notebook entries and experiment records in the company's Benchling workspace. He has been opening them one at a time and copying notes into a document.

The Benchling connector, part of Claude for Life Sciences, fits this job. It connects Claude to Benchling R&D platform data, so Devraj can ask his question in ordinary language and receive a clear summary. That summary links back to the source experiments, notebooks and structured records, which lets him open the originals and check each point before reporting to his manager.

Existing access permissions are maintained, so connecting Claude does not alter what the company has already decided about who may see which Benchling data.